Claude Platform on AWS and Amazon Bedrock (bedrock-runtime) both offer Claude Opus 5.6, each under its own model ID:

| Platform | Model ID |
| :---- | :---- |
| Claude Platform on AWS | `claude-opus-5-6` |
| Amazon Bedrock (bedrock-runtime) | `global.anthropic.claude-opus-5-6` |

The first string matches the ID used on the Claude API. The Bedrock string adds the prefix `global.anthropic.` in front of the same name.